One parent-organization key might read Security posture results for three linked organizations in turn through the Compliance API. Each request that clears the key, scope, and version checks without a query parameter leaves a `compliance_api_accessed` activity, and all three records carry `null` in `organization_uuid`. That field therefore cannot tell them apart. The organization read by each request is named in the activity's `url` field.